# Decision guide: memory, channel instructions, or a plugin in Claude Tag

A member of a Slack channel who wants Claude Tag (Claude in Slack) to work differently has three tools. The right one depends on the kind of change.

**A quick preference about format, length, thread behavior, or schedule: tell Claude.** No admin takes part. Say "remember for this channel: post reports as a table" to set a format, or "ask before posting anything longer than a screen" to make Claude less chatty. "Stay quiet in this thread unless someone tags you" controls when it follows a thread, and "every morning at 9, post a digest of open threads" sets up scheduled work. Claude stores these in channel memory, the facts it saves while working in the channel. To confirm the result, ask "what do you remember about this channel?" and fix any error.

**A rule that should rank above memory: use Channel instructions.** The channel's Configure page on claude.ai has a **Channel instructions** field for standing guidance, and that guidance outranks channel memory.

**A tool or process Claude needs to learn: add a plugin.** A plugin bundles one or more skills, which are instructions for using a tool or following a process. On the Configure page, the **Plugins** card on the **Tools and access** tab lists the plugins Claude has in the channel, and members can add more there.

| Group on the Plugins card | Can members remove these? |
| :- | :- |
| **Added by members** | Yes |
| **Added by your admin** | No |

The second and third options depend on admin policy. If an admin has restricted editing to admins, members can neither edit the channel's settings on the Configure page nor add plugins there.